A subagent reading a platform calls only the tools named to it, by exactly the names given, so a guessed prefix or the platform's name in a tool's place will not do. Anthropic's Claude for Financial Advisors plugin therefore has Claude look up full tool names, in its tool list or with a `ToolSearch` on the platform's name, and hand over all of them. Finding none does not cancel the read; the dispatch reports that and goes out. Household identity, target system, field schema and time window accompany it. These instructions come from the alts-brief skill.